**Turning on Option shortcuts for Claude Code in Apple Terminal**

Option+Enter and similar Claude Code shortcuts can be activated in Apple Terminal automatically or by hand. The automatic route, through the first-run terminal setup prompt or `/terminal-setup`, enables the needed setting only on macOS 26 and earlier. Each also switches off your profile's audible bell, though `/terminal-setup` doesn't touch the bell in screen reader mode. To do it manually, open Settings → Profiles → Keyboard and check the box labeled "Use Option as Meta Key".